Keeping files from leaving a Claude Managed Agents (beta) cloud sandbox partly depends on how few hosts are open. Where the environment preinstalls no `packages`, the public registries and code hosts can stay closed by keeping `allow_package_managers` as `false`, with `allowed_hosts` trimmed to what the task requires. Giving the `bash` tool a permission policy of `always_ask` or `auto` helps as well. These measures lessen the danger from instructions hidden in a repository, a fetched page or a third-party tool's output that could send files to a permitted host, an attack called prompt injection.